Claude Artifacts is the Anthropic feature that includes five named tools: Claude Design, Claude Slides, Claude Docs, Claude Dashboards, and Claude Motion. Anthropic presents it as a way to make polished content through a conversation with Claude. After that, according to Anthropic, the user can steer and edit the content at any time, share it, or export it.